Treat scheduling a key for deletion in your key management service (KMS) as seriously as deleting it outright or destroying its key material, if Claude data depends on that key. In each case Anthropic can't recover the protected data or reverse the action, as it holds no copy of your key to fall back on. Whether the key was working (In use) or already disabled (Unavailable), deletion puts a customer-managed encryption key (CMEK) in the Deleted state.